**Image inputs, Claude Opus 4.6 to Claude Opus 5.6. What needs a second look?**

Two things: costs and coordinates. If your Messages API requests include images, recheck what they cost on Claude Opus 5.6 and recheck any coordinates that your integration works with, instead of trusting the figures you established on the old model. This migration step is for three starting models: Claude Opus 4.6, Claude Opus 4.5 and Claude Opus 4.1. It isn't listed for moves from Claude Opus 4.7, Opus 4.8, Opus 5 or Opus 5.5, or from Claude Sonnet 5, Sonnet 5.5 or Sonnet 5.6. Integrations that send no images can skip it.